A consultant advises three clients who all ask for extra safeguards on employee prompts: a museum using Claude only in-house, a vendor whose Claude-powered grant-writing product runs on Claude Platform, and a retailer-tools company whose customer traffic runs on another platform. One set of instructions won't serve all three.

The feature they want is Enterprise Frontier Safeguards (EFS), currently in beta, and the starting point differs:

- The grant-writing vendor, if it offers EFS to its customers, takes the internal-organization route. It creates or links a separate organization for staff use, which gets EFS under the same EFS terms.
- The museum doesn't serve Claude to customers, so it follows the regular EFS setup on Claude Platform.
- The retailer-tools company starts by checking EFS availability, since its customers' traffic runs on a different platform.